**When moving to Claude Team requires cancelling first**

Certain Claude subscribers have to cancel their individual plan themselves before starting a Team upgrade, because an in-place upgrade isn't available to them. They cancel in their Apple ID settings and begin the upgrade afterward. If they want money back for the old subscription, they ask Apple directly. This is the route for people who signed up for Claude Pro, Max, or Ultra through the Apple App Store.